**`relay authenticated` sounds like good news, but our Claude Enterprise MCP tunnel client prints it repeatedly and doesn't come up. I tail the log with `--since`. What am I missing?**

Possibly the one line that explains it. A tunnel client refused because the tunnel is at its limit waits and keeps repeating `relay authenticated`. The line that confirms this is `relay reports this tunnel at capacity`, and it shows up only in about the first minute of the wait. A `--since` filter can cut that minute off, so read the tunnel client's log without it. On Helm, if the line is older and comes from a pod showing `2/2` under `READY`, it needs no action.